A tutoring startup runs its study helper on Sonnet 5.5 through the Claude API. Students stare at an empty screen while the model reasons before its first word, and the lead engineer wants the least reasoning that this model allows without switching models.

The lowest thinking setting on Sonnet 5.5 is `between_tools`. Thinking is the reasoning a model writes before and between its answers and tool calls. This setting skips the up-front thinking before a reply's first output and keeps a lighter amount of thinking between tool calls, so it differs from turning thinking off entirely. It works only at `high` effort or below:

```json
{
  "thinking": {"type": "between_tools"},
  "output_config": {"effort": "high"}
}
```

Sonnet 5.5 does not accept `{"type": "disabled"}`; among Opus 5.5, Sonnet 5.5 and Haiku 5.5, only Haiku 5.5 does. The engineer should check answer accuracy on an eval before shipping the change.